After a person types in address details while signing up for a Claude Team plan, an extra field may appear. Its appearance is conditional on the entered address being eligible for tax purposes, and filling it in is not required. This optional field, revealed by the address step, is where the organization's Tax or VAT ID goes.